**Q: Since the Standard seats are free, I figure the catch is that Anthropic trains Claude on our lab's chats under the Claude Team plan for scientists. True?**

Not by default. Anthropic doesn't train its models on user data from Team and Enterprise plans by default, and that includes the Claude Team plan for scientists, whether a seat is Standard or Premium. There is an exception to know about. If a user explicitly opts in or submits feedback, those conversations may be used to improve Anthropic's models or products. Both cases depend on an action that the user takes.